`rbac_group_order_limit_exceeded` is an error code of the Set RBAC Group Claude Code Managed Settings endpoint in the beta Claude Code Managed Settings API for Claude Enterprise organizations. It arrives with HTTP status 400, as the value of `error.details.error_code` in the response body. It means the RBAC Group order, `rbac_group_order`, already contains the most groups allowed. The fix is to delete another group's Claude Code managed settings first.